Everyone on a mobile team agreed that the scoring rules for their bug-report summarizer looked reasonable: mention the device, the steps and the error. The developer, whose tool runs on Claude, is about to grade 300 cases and trust the average.

A smaller step comes first. In an eval for a Claude-powered application, a rubric (the criteria a grader applies to each output) can look sensible in the abstract and still reward the wrong thing. The only way to catch that is to look at what the grader actually does: run it on a handful of cases and read the grades alongside the outputs.

The developer tries five reports. The top grade goes to an output that copied the whole report nearly word for word, which satisfies every rule and summarizes nothing. The rubric gets revised, and a fresh batch is graded and read before the full run.